**How quickly billing stops after an unlink**

Roughly 10 seconds is the typical window in which the Claude API starts refusing requests billed to a customer after their Linked billing (beta) connection ends. That timing assumes two conditions: the app hasn't been deleted, and no replacement connection exists. A back end should be ready for two different responses. If the request carries the access token of the connection that ended, it may fail with `401 authentication_error`. The Linked billing error for this refusal is named `user_profile_billing_not_authorized`.